Two hosts are named as connection targets in the marketplace listing of the Elastic plugin for Claude: mcp.elastic.co and www.elastic.co. Each belongs to a separate MCP server in the plugin. The host mcp.elastic.co is reached by the server named "Elastic", while www.elastic.co is reached by the server named "Elastic Docs".